**Q: This one's confusing me. My browser happily says "Connected," but Claude Desktop insists the sign-in to our LLM gateway failed. A colleague gets `Token exchange failed (HTTP 401)`. Are these related?**

Yes, both symptoms usually share a cause in Claude Desktop on third-party (3P). The application in your identity provider is probably registered as a confidential (Web) client, a type that expects a client secret. Claude Desktop is a public PKCE client and doesn't send a client secret.

The fix is on the identity provider side: register a public/native client instead, which is **Native Application** in Okta or the **Mobile and desktop applications** platform in Entra ID. You may need a new application, since the type generally can't be changed after creation.